The worked example in the geometry estimate contract of Anthropic's claude-for-manufacturing plugin is a YAML estimate filled with sample data. It covers a path `C2` part, meaning one whose model is generated from a drawing, built in Fusion. Header fields come first, followed by `model`, `stock`, `datums`, `features`, `setups`, `operations`, `tolerances`, `unreadables`, `questions_for_estimator`, `cost_down_proposals` and `approval`. It closes unapproved:

```yaml
approval:
  status: draft
  by: null
  at: null
  note: null
```